**Can an auditor see what Claude in Outlook actually drafted or searched for?**

Largely yes, through tool spans. In the telemetry that Claude for M365 exports to a custom OpenTelemetry collector, a tool span has a `tool.input` attribute holding whatever Claude handed to that tool. Examples include a drafted email, a script, or the words used in a web search. Two limits matter for an audit. The attribute records the input only up to the attribute size cap, so a long input may not be complete. Also, a few kinds of tool call have no tool span, which means there is no `tool.input` to read for them. A collector delivered by an administrator-managed settings document receives only the content categories that document selects.